**How do I estimate what a big Claude Code workflow will spend before I commit?**

*I want a dynamic workflow to audit our whole monorepo, but I'm nervous about launching it blind. Any way to test the cost first?*

Try it on a small piece of the job before the full thing. For a code audit, point the workflow at a single directory; for research, ask a narrow question. That trial run gives you a sense of the spend before you scale up.

You also keep an exit. A dynamic workflow, the script Claude writes to coordinate many subagents, can be stopped whenever you like from the `/workflows` view in Claude Code. Work that has already completed is usually kept when you stop, though that is not guaranteed in every case.